**I've managed engineers for a long time, and I've never fully trusted PR counts as a productivity signal. Why would Anthropic put pull requests at the center of Claude Code's contribution metrics?**

Anthropic acknowledged the limitation. When it launched Claude Code contribution metrics on January 29, 2026, it said that pull requests alone are "an incomplete measure of developer velocity." Its reason for using them anyway is that it has found them to be a close proxy for what engineering teams care about, which it listed as shipping features, fixing bugs and delighting users faster. Pull requests are also not the feature's only data point: it reports lines of code committed and per-user contribution data too, and Anthropic designed it to complement a team's existing engineering KPIs (key performance indicators).